When a Model Context Protocol (MCP) tool written in Rust with `rmcp` needs to send readable text and schema-matching JSON in a single reply, both fit in one value. The text, such as a formatted weather forecast, goes in `content`. The JSON that conforms to the tool's advertised output schema goes in `structured_content`. These two fields belong to `CallToolResult`.

```rust
// content is set from the text block; value is the serialized JSON
let mut result = CallToolResult::success(vec![ContentBlock::text(text)]);
result.structured_content = Some(value);
Ok(result)
```